One tool server at an escape-room franchise runs right beside the pods that connect it to Claude, in the same Kubernetes namespace. A developer who is restricting outbound traffic lists only the two servers that live elsewhere, figuring that the neighbor is covered.

With the egress policy of the Claude Enterprise MCP tunnel Helm chart, it no longer is. A default rule allows pods in the release's namespace, and the first entry in `networkPolicy.egress.mcpServers` ends that rule. The neighboring MCP server needs an entry of its own alongside the others.

An entry picks out a server in one of two ways: by labels, namespace, and port, or by CIDR and port.

```yaml
networkPolicy:
  egress:
    enabled: true
    mcpServers:
      - {labels: {app: docs-mcp}, namespace: docs, port: 8080}
      - {cidr: 10.0.12.7/32, port: 9000}
```